**A credential helper that could hang all night**

Petra's team gets its AWS credentials into Claude Code through the `awsCredentialExport` setting. One evening the export stalled, and the session sat waiting until she found it the next morning. She has been considering a watchdog script to kill stuck sessions.

Claude Code now bounds that wait itself. Version 2.1.332 (November 25, 2026) changed `awsCredentialExport` to time out after 10 minutes instead of waiting forever. On that release or later, a stalled export no longer holds things up indefinitely, so Petra's first step is to run `claude --version` on each machine and update the older ones.

The limit has a second consequence. An export that is merely slow is under the same clock, so whatever Petra has configured in `awsCredentialExport` has to finish within 10 minutes.